A startup founder building on someone else's model suspects that the relationship runs one way: the lab ships, and the customer adapts. She asks whether a customer's reports ever change anything. Walden Yan, co-founder and CPO of Cognition, the company that makes the AI software engineer Devin, described a different experience in a Q&A with Anthropic. "The feedback loop goes both ways," he said. In one direction, Anthropic has sent engineers to work with Cognition on trying new capabilities with models. In the other, Cognition gave feedback and sent a lot of examples, and Yan said this did improve future models. The claim about improvement is Yan's own account of how Cognition and Anthropic have worked together.